**Q: How do I list, inspect and update our organization's API keys with the Anthropic TypeScript SDK? I'm also unsure what to type the list result as.**

Organization API keys are handled in beta under `client.beta.organization.apiKeys`.

```ts
const page = await client.beta.organization.apiKeys.list({ ...params });
const key = await client.beta.organization.apiKeys.retrieve(apiKeyID);
const updated = await client.beta.organization.apiKeys.update(apiKeyID, { ...params });
```

`list` sends GET /v1/organizations/api_keys and returns a `BetaAPIKeysPage`, a type name with no `Cursor` suffix. `retrieve` takes just the key's ID and sends GET /v1/organizations/api_keys/{api_key_id}. `update` sends a POST to that same path, with the ID followed by params. Retrieving and updating both return a `BetaAPIKey`.